**Q: What does the vuln-scan skill actually do?**

The vuln-scan skill supports the discovery step of the find-and-fix loop in Anthropic's guide "Using LLMs to secure source code" (May 27, 2026), and it comes from the repo that accompanies that guide. Discovery is the step where models look for vulnerabilities in your source code. The skill reads your `THREAT_MODEL.md`, the threat model file kept with the code. It then partitions the target into focus areas and fans out parallel review agents per area. Its output is structured findings, which the next steps of the loop consume directly.